Every entry in a weekly email digest for programmers is squeezed to a single line by a script its author wrote. Last week the script cut an item on what Anthropic retains down to "Claude: eligible", and readers replied asking what exactly was eligible.

The item concerned the Claude Messages API and zero data retention (ZDR). Anthropic describes the scope of that eligibility as "Standard API calls for generating Claude responses", and the applicable endpoint is `/v1/messages`. A qualifier comes with it: restrictions apply to Covered Models, a category of models that Anthropic names in its data handling terms for this API.

A corrected line therefore carries three parts: the endpoint, the quoted scope and the exception. The author can write: "Messages API (`/v1/messages`): ZDR eligible for standard API calls for generating Claude responses; restrictions apply to Covered Models."